**Q: Do I have to type a slash command to get the performance-report skill in Anthropic's Marketing plugin going? I assumed plain requests wouldn't work.**

Plain requests work too. The performance-report skill, part of the Marketing plugin in the knowledge-work-plugins GitHub repository, lists two kinds of trigger. One is running the `/performance-report` command, whose argument hint is `"<time period or campaign>"`, so you would follow the command with the window or campaign you care about:

```
/performance-report last quarter
```

The other is simply asking for a marketing report, a performance analysis, campaign results or a metrics summary. Either route leads to the same skill.